Will turning Claude off let Terraform remove a Claude Tag channel that the API just refused to remove? It depends on the error. If a channel setting blocks removal through the API, it won't: stop managing the channel and ask an organization owner to remove it in claude.ai. That case shows up as a `400` without a code. If the obstacle is that Claude is on, applying `enabled = false` first is the fix, and the error code reads `slack_channel_enabled`. The API is in beta for Claude Enterprise organizations only.